The `ZoomVideoSDKResolution_` options include five fixed sizes for Canvas API video subscriptions, as listed in the Zoom plugin's Windows Video SDK example. They sit alongside `ZoomVideoSDKResolution_Auto`, the recommended option, in which the SDK chooses.

| Option | Resolution | Use case |
|---|---|---|
| `ZoomVideoSDKResolution_90P` | 160x90 | Thumbnails |
| `ZoomVideoSDKResolution_180P` | 320x180 | Small previews |
| `ZoomVideoSDKResolution_360P` | 640x360 | Standard |
| `ZoomVideoSDKResolution_720P` | 1280x720 | HD |
| `ZoomVideoSDKResolution_1080P` | 1920x1080 | Full HD |